Does a graduate student need to log in to get a long, sourced investigation of a topic, or can she do everything anonymously? Amira asked herself this after adding the Parallel plugin for Claude and running a few quick lookups for her literature review. The plugin's marketplace listing draws a line between two levels of use. Searching the web and reading pages work without an account, which explains why her early lookups needed no setup. Deep research with citations is on the other side of the line: the listing says "Sign in for deep research with citations." Amira can therefore keep searching and reading pages without signing in, and she has to sign in at the point where she wants deep research that comes with citations.